**Q: New to the Claude API here. I keep seeing "extended thinking" mentioned next to plain "thinking". Are those two different things, and do I need the extended one?**

Extended thinking is one special case of thinking, made for earlier Claude models such as Claude Haiku 4.5 and Claude Opus 4.5. What sets it apart is the budget: each request carries a token count in `budget_tokens`, and the model reasons against that number before it begins the answer. You only need it when you want thinking from a model that lacks adaptive thinking, the recommended mode that takes no budget. Extended thinking is deprecated, and Claude 4.7 and later models reject it with a 400 error.